Replaying old agent transcripts, Dario finds entries where the end of a planning phase listed shell permissions in plain words, such as "run the tests". He wonders whether his TypeScript Agent SDK app can still rely on those entries to grant command access.

It can't. The entries are the `allowedPrompts` field of the `ExitPlanMode` tool, which exits plan mode, the mode where Claude researches and presents a plan before making changes.

```typescript
type ExitPlanModeInput = {
  /** Deprecated: no longer used. */
  allowedPrompts?: Array<{
    tool: "Bash";
    prompt: string;
  }>;
  [k: string]: unknown;
};
```

Before Claude Code v2.1.205, the field requested prompt-based Bash permissions for implementing the plan. It is now deprecated and ignored. Claude Code still accepts it so that existing callers and transcripts validate, which means Dario's old records load without the field having any effect.